**Moving a Go budget tool past the 1.x releases**

Marta maintains a Go tool that lists her company's spending caps, then loops through the results and discards everything outside one workspace. She is on version 1.84.0 of the Anthropic Go SDK (anthropic-sdk-go) and wonders whether the next release is a routine bump.

It is a major one. Version 2.0.0, released 2026-10-21, added support for the new API version 2026-10-21, and that change was marked as breaking. Marta should treat the move from 1.84.0 to 2.0.0 as an upgrade that needs testing before it ships.

The release also addresses her loop. Version 2.0.0 added a `workspace_id` filter to list spend limits, so she can ask for one workspace's limits in the request. It added the `usage_tier` scope type to list spend limits as well.